# How to send a gap notification through gap-surfacer

These steps describe Slack messaging in the gap-surfacer skill, part of the regulatory-legal plugin in Anthropic's claude-for-legal repository. They apply to every kind of message the skill sends: assignment notices, overdue reminders, bulk notifications and status reports.

**1. Decide who receives notifications.** Owner notifications are on by default. To opt an owner out, leave the `owner_slack` field of the gap entry empty. Otherwise it holds the owner's Slack identity:

```yaml
owner: "[name from policy index]"
owner_slack: "[Slack user ID or handle, if known]"
```

**2. Read the preview.** The skill instructs Claude to show exactly what will go out and to whom, in the form "I'm about to send this to [N] people: [preview]."

**3. Answer the citation question if it appears.** When a message includes citations, deadlines or compliance conclusions, Claude is told to add: "⚠️ The citations in this message are unverified — I'm not confirming they're current before sending. Do you want me to add a 'verify before acting' line?"

**4. Give an explicit yes.** Claude is to wait for it and send nothing without it.

**5. Expect to confirm again next time.** The rule has no exceptions: "Not on a cadence. Not in a batch. Not because it was sent yesterday."

The skill gives its reason for the repetition. It calls auto-send without confirmation the most irreversible action in the plugin, because it would deliver content that the plugin's own footer says may be wrong to people who have no way to check it.